**Q: What happens to the API keys and passwords I stored in the Claude Science app once I switch to Claude?**

None of them transfer, and whether you can re-enter them depends on the site. For a site that a plugin lists, you can save the API key again in Claude; on Team and Enterprise, your admin has to turn that on first. Watch one interaction: while that site is in your allowed websites, Claude doesn't use the key.

Other credentials saved in the standalone Claude Science app, such as passwords and API keys for sites that no plugin lists, have no equivalent in Claude yet. Some services offer a sign-in you can use in their place.